The `multiagent_20261001` block and the `workflow_run.*` events belong to dynamic workflows in Claude Managed Agents (beta), and older SDK releases have no types for them. On such a release, upgrade the SDK; Python needs 1.13.0 or later. If upgrading isn't an option, or no release has the types yet, build the request with cURL or `ant` and leave a note to upgrade later. Don't cast the block or the events, and don't silence the type checker, to force an older SDK to accept them.